Faster development and deployment of AI features for an engineering team, accurate and high-context code generation for users, and several AI features implemented across one platform: these are the outcomes that Anthropic attributes to Claude in its customer story about GitLab. The story covers GitLab's DevSecOps platform, where Claude 3 models were the ones selected to power the GitLab Duo features.